A platform engineer at a logistics company is building a help-desk bot. When a manager signs off on a ticket, the bot should turn on the connector that staff asked for. She needs to tell the organization's administrator which credential the bot requires.

The call her bot makes is Approve Connector Request, `POST /v1/organizations/connector_requests/{directory_connector_id}/approve`, and its accepted credential is an Admin API key with the `write:connector_requests` scope. That scope name is what belongs in her request to the administrator. With such a key, the bot can enable a directory connector for the organization and approve every member waiting on it.

Each call also needs the header `anthropic-beta: ce-connectors-2026-09-16`, since the Connectors API is in beta. It works for Claude Enterprise organizations, but not for Claude Platform (Claude Console) organizations or ones with HIPAA readiness enabled.